**Can my Slack notifier build its message straight from the Managed Agents webhook body, skipping any extra API call?**

Only if the event type and resource IDs are all the message needs. Managed Agents webhooks, the POST notifications Anthropic sends when a resource changes state, use a thin payload that leaves out the resource's state. To say anything about the session itself, fetch it with the ID from the event. With the Python SDK, where `event` is the value returned by `client.beta.webhooks.unwrap()`:

```python
data = event.data
if data.type == "session.status_idled":
    session = client.beta.sessions.retrieve(data.session_id)
    notify_user(session)  # your own function
```

The `retrieve` call returns the session's current state, and that object is what your notifier should read from.